A Console Admin API key can read a Claude Console organization's IP allowlist through the Admin API (beta), but replacing the list calls for an access token. Other credentials that can read it are an access token with the `org:admin` scope, a personal key, and a service account key. A personal or service account key has to meet two conditions: it isn't scoped to a workspace, and the account linked to it has the admin role.